**When Claude cannot edit settings.json during a migration**

In Run 3, an agent was stopped from editing settings.json by the platform's self-modification protection, and it escalated, which Anthropic's Claude Code Migration Kit judges to have been correct. Two paths remain open in that situation, both handled by the human: editing the file by hand, or acting as build daemon as `prompts/05` describes. Claude itself is not to treat the block as a fault to get past. The kit's CLAUDE.md forbids routing around a live deny whichever layer enforces it.